The upgrade plan for a plant-nursery inventory chatbot was a single line: change the model string to `claude-sonnet-5-6`. The bot, however, builds its requests through an agent framework that was last updated months ago, and the SDK is pinned to an old version as well.

Both dependencies belong in the plan. The SDK constant for Claude Sonnet 5.6 comes with the latest version of the SDK, so code that refers to models by constant needs that update.

The framework matters if it adapts requests according to the model ID. A release that doesn't recognize the new ID might send settings that Claude Sonnet 5.6 rejects, even though the bot's own code never sets them. The fix is a framework release that knows `claude-sonnet-5-6`. A gateway that adapts requests by model ID needs the same treatment.